An estimated 70% of underwriting and claims decisions in insurance rest on human judgment instead of structured rules, and an average carrier makes millions of such decisions in under an hour. Underwriting decides whether to accept a risk and how to price it, while claims decides what gets paid and when; together they are said to drive 100% of the industry's value. These are the claims of Bill Pieroni, Global AI, Strategy & Growth Executive at DXC Technology, in Anthropic's case study on DXC.